An online tabletop-game platform has a Claude Fable 5.1 agent that edits rule-engine code. Its developer wants to hand the model a short note after each batch of tool output, one that matters for the next reply only and then drops out of the model's view.

Claude API's turn-scoped system messages were built for this kind of note. Each one is an entry in `messages` with `role: "system"` and `clear_at: "next_user_message"`. As soon as a later user message exists in the conversation, the API clears it.

```python
messages.append(
    {"role": "system", "content": "...", "clear_at": "next_user_message"}
)
```

The feature is in beta, so every request that uses it carries the beta header `mid-conversation-system-clear-at-2026-08-21`. In the Anthropic Python SDK that means passing `betas=["mid-conversation-system-clear-at-2026-08-21"]` to `client.beta.messages.create`.